**Adding summaries to an agent that already has a task budget**

Before wiring application-triggered summaries into a Claude agent with a task budget, check what the request builder puts under `output_config.task_budget`. With on-demand compaction, a beta on select models enabled by the `compact-2026-09-04` header, one value there causes a 400 error. It fails the request that sends `"compaction": {"type": "summarize"}`, and it fails every request whose `messages` include the resulting `compaction` block. The value to leave out in both cases is the budget's remaining amount, `output_config.task_budget.remaining`.